Setting degrees of freedom in an Agent Skill means matching how specific the instructions are to how fragile and how variable the task is. An analogy casts Claude as a robot exploring a path. On a narrow bridge with cliffs on either side, only one way forward is safe, so the author chooses low freedom, with guardrails and exact instructions. In an open field without hazards, many paths succeed, so the author chooses high freedom and offers general direction.